# Worked example: publishing a code review Plugin

An administrator at a Claude Enterprise organization has packaged a Plugin named `code-review-helper`, containing one skill, into an archive that includes the manifest `.claude-plugin/plugin.json`. The Plugins API suits the task, since the organization is not a Claude Platform (Claude Console) organization and does not have HIPAA readiness enabled. With an Admin API key scoped to `write:plugins`, she calls Create Plugin:

```bash
curl https://api.anthropic.com/v1/organizations/plugins \
    -H 'Content-Type: multipart/form-data' \
    -H 'anthropic-version: 2026-10-21' \
    -H "Authorization: Bearer $ANTHROPIC_API_KEY" \
    -F 'files[]=@/path/to/file'
```

The part is named `files[]`, because a part called plain `files` is not read. She sends no `marketplace_id`, so the Plugin is headed for the organization's library marketplace.

**First attempt: HTTP 409.** The error code is `skill_name_taken`. In the library marketplace, a Plugin is refused when one of its skills shares a name with an organization skill that the Plugins API does not list, and `details.skill_name` tells her which name clashed. She could remove that organization skill in claude.ai. She chooses the other remedy and renames her skill to `review-pr`.

**Second attempt: HTTP 200.** Two fields of the returned Plugin object read as follows:

```json
"components": [
  {"description": "description", "name": "review-pr", "type": "skill"}
],
"content_scan": {
  "assessment": "warn",
  "reason": "credential_exposure",
  "status": "completed"
}
```

The `components` array confirms the rename: its entry has the `name` `review-pr`, the `type` `skill` and a `description`. The `content_scan` object reports a finished scan in `status`, with `warn` as the `assessment` and `credential_exposure` as the `reason`.